Enterprise Data Controls is a Claude Platform beta for turning off Anthropic Human Review on Anthropic-managed storage. It is provided under the organization's agreement with Anthropic, for example the Internal use only terms, the Commercial Terms of Service, and the Service Specific Terms. Eligible enterprise organizations obtain it together with Enterprise Frontier Safeguards (own storage, own review) by accepting the terms on the Claude Console's Programs page, platform.claude.com/settings/programs. Before accepting, an organization should read what getting access changes.